**Why don't my Google Cloud Safety Cases have `rvc_` IDs?**

*I wrote tooling that expects `rvc_` IDs, an organization ID in the path, and the Safety Cases API. None of it lines up with what's in my bucket.*

All three assumptions fail on Claude Models on Google Cloud (Google managed). A Safety Case is what Enterprise Frontier Safeguards (EFS, in beta) places in your bucket when automated review finds possible misuse. On this platform:

* Paths have no organization ID. Cases arrive in `gs://YOUR_BUCKET/review-cases/`, and responses go to `gs://YOUR_BUCKET/review-responses/CASE_ID.json`.
* The case's ID is a UUID that doesn't start with `rvc_`.
* The Safety Cases API isn't available.

Have your tooling read cases from the bucket and save response files there, using the UUID as `CASE_ID`.